**No API key exists for our setup. How do I get something to authenticate a hand-written HTTP request to Claude Models on Google Cloud (Anthropic managed)?**

Use a Google access token from Application Default Credentials (ADC), the mechanism through which Google Cloud finds credentials for your identity. If the gcloud CLI is installed on the machine, one command prints a token:

```bash
gcloud auth application-default print-access-token
```

Put the output in an `Authorization: Bearer` header. For local development, run `gcloud auth application-default login` first so that ADC has credentials to work with.

Treat the token as disposable. These access tokens are short-lived, so a copy saved in a config file or secret store will stop working. Run the command again whenever you need a token instead of keeping one around. Claude Models on Google Cloud (Anthropic managed) doesn't use API keys at all.